**Bundle attachment and federated connections in Claude Tag**

A bundle in Claude Tag holds connections, including federated ones such as a gateway or a Google Cloud identity. Where the bundle is attached affects whether Claude can use a federated connection in three kinds of Slack channel: one with guests, one shared with another company through Slack Connect, and one shared across workspaces in an Enterprise Grid. In these channels, for example, a channel rule alone isn't enough, and a request that depends on it can fail.